Through the text editor tool on the Claude API, Claude can view files, create them and edit them. It applies whenever Claude needs to read or change files. Being client-side, the tool acts through the developer's implementation, so the developer's harness performs each operation that Claude requests. Anthropic provides a reference implementation for the text editor tool, as it also does for the bash tool, the client-side tool for shell commands.